Bash and PowerShell permission handling changed in two ways in Claude Code 2.1.319. First, when a session has an exact ask rule for a Bash or PowerShell command and a broader deny rule also covers that command, the command is refused rather than asked about. Second, the Bash tool now asks for permission before it runs `which` with flags that fall outside a lookup/display set.